**Waiting time counts on the team clock**

A lead that sits idle for its helpers, or an agent stuck behind a slow tool, sees that delay in its next clock line. This works because the line is rendered at the moment a request is sent. Agents also learn the elapsed time before their first action, since the line is attached to the task prompt; on later turns it lands after the last tool result, alongside teammates' messages. The function responsible in the Claude Cookbook's Python recipe on multi-agent latency pressure and budgets is `stamp_elapsed`, invoked ahead of each Messages API call. Its tool-result branch:

```python
elif content and content[-1].get("type") == "tool_result":
    content[-1]["content"] += f"\n\n{line}"
```